Ingrid, a consultant, splits her week between chatting with Claude, coding a small internal tool, and mocking up client presentations. She wonders whether her design work draws on its own allowance or on the same one as everything else.

It is the same one. Claude Design now shares usage limits with the rest of a user's work with Claude, including Claude Code. Ingrid's mockups in Claude Design, her Claude Code sessions, and her other work with Claude all fall under those shared limits.

Anthropic announced the change in its article "Claude Design now stays on brand for daily work." It said that most people will get much more headroom to create, and that those hitting limits will do so less often. The claim is about most people, and Anthropic did not say that the limits go away.